**`filter[]` on Get Skill Usage**

`filter[]` scopes the results of the Claude API's Get Skill Usage endpoint (Claude Enterprise plan, `read:analytics` scope). Each entry has the form `dimension:value`, for example `filter[]=rbac_group_id:{id}`. The supported dimensions are `product`, `rbac_group_id`, `share_status`, `skill_name` and `user_id`; an unsupported dimension returns 400. Repeating the parameter gives OR within a dimension and AND across dimensions, with at most 100 entries. This request matches public or organization skills used in Claude Code:

```http
GET /v1/organizations/analytics/skills?date=2026-03-02&filter[]=share_status:public&filter[]=share_status:organization&filter[]=product:claude_code
```